**How an MCP host finds and reads a skill under SEP-2640**

An Agent Skill is a directory of files, at minimum a `SKILL.md`, that gives an agent structured workflow instructions. SEP-2640, the Skills Extension proposal for the Model Context Protocol (MCP), describes how a server delivers such skills as MCP resources. It was created on 2026-04-23 and has Final status. It is preserved as a historical record of the accepted design, so later protocol changes are absent from it and the current MCP specification holds the authoritative requirements.

The design starts from the URI. A server has no obligation to make its skills enumerable, because `resources/read` works on a skill's URI whether or not any listing includes it. The matching duty falls on the host application: hosts MUST be able to load a skill when the URI is all they have. A model might get `skill://git-workflow/SKILL.md` from the server's instructions, from another skill or from the user, and in each case it can read the skill.

Three mechanisms are layered over that baseline:

| Mechanism | Kind | Purpose |
| - | - | - |
| `skills/list` | Discovery | Enumerates skills; every server declaring the extension implements it |
| Pointer in server instructions | Discovery | Optional; directs the model or host to a skill |
| `skills/get` | Retrieval | Returns one skill's entry, meaning its metadata and digests |

The two discovery mechanisms answer the question of which skills exist. Retrieval assumes the host already holds a URI and does not depend on how the URI arrived. For that reason `skills/get` also answers for skills that appear in no listing.